An Amazon EventBridge rule matching `PutObject` and `CompleteMultipartUpload` can alert you to new Safety Case and Safety Notice files in an Amazon S3 Case bucket for Enterprise Frontier Safeguards (beta). Turn on CloudTrail data events for `review-cases/` and `review-notices/` first. Anthropic can overwrite a Safety Case file, for example at closing, so the rule can match one file more than once; read `status` in the file. The alternative is a recurring `ListObjectsV2` job on both prefixes that alerts on objects missing from the previous run's list. Neither method changes the bucket.